Extended thinking and adaptive thinking are two different modes on Claude Platform. Extended thinking is the manual mode of earlier models, where the developer sets `budget_tokens`. Adaptive thinking, the mode that Claude Sonnet 5 uses, leaves the amount of thinking to the model. It is on by default for Claude Sonnet 5, and the developer's control over its depth is the `effort` parameter.